**New to this. If a workspace stays on Anthropic's storage and we don't bring a bucket, do we get any say over encryption or over who looks at flagged cases?**

Yes, through Enterprise Data Controls on Claude Platform. It offers two options on Anthropic-managed storage: you can use a customer-managed key, meaning one held in your own key management service, or you can turn off Anthropic Human Review.

Your organization gets Enterprise Data Controls by accepting the EFS and Enterprise Data Controls terms, which also grant Enterprise Frontier Safeguards (EFS), a beta Zero Data Retention offering. Keep the two apart when planning. A workspace on Anthropic-managed storage isn't on EFS, because Anthropic stores encrypted copies of its prompts and responses. EFS needs a bucket that you own, and under EFS Anthropic Human Review is always off.